Anthropic's financial services guide to building autonomous AI agents illustrates the cost of manual work with a commercial loan application. It asks readers how many systems their last application touched and how many people had to move data between those systems by hand. Each handoff, the guide says, adds hours, introduces errors and frustrates both staff and customers. Multiplied across thousands of transactions, the guide puts the result at millions in preventable costs, along with burned-out employees who could be doing more valuable work.